**The single-session endpoint: success, 400 and 404**

`GET /v1/compliance/apps/sessions/local/{session_id}` fetches metadata for one Claude Enterprise session on a user's machine through the Compliance API. Success returns the same session object as the list endpoint, with no envelope and no transcript. A malformed ID gets 400 Bad Request. A 404 Not Found covers four undistinguished cases: the session is outside the organizations the key can read (including under another parent organization), it does not exist, zero data retention is in effect for it, or all its calls aged past retention.

```bash
curl --fail-with-body -sS \
  "https://api.anthropic.com/v1/compliance/apps/sessions/local/clls_01HxKpLmNoPqRsTuVwXyZaBc" \
  -H "x-api-key: $ANTHROPIC_COMPLIANCE_ACCESS_KEY" \
  -H "anthropic-version: 2026-10-21"
```